**Sweeping or fuzzy government data requests: can Anthropic say no?**

Yes. Anthropic may reject a government request for user information when the request is overly broad or vague. Either problem is a ground for refusal: a request that reaches too widely, or one that is unclear. The policy says that Anthropic "may" reject such requests, so it does not promise that every broad or vague request will be turned down. Alongside this option, Anthropic evaluates each government request it receives to ensure that the request is legally valid.